**Q: The claude-tag-oncall skills have names like `incident-sitrep`, so I figure I type them as slash commands in Slack?**

No. The claude-tag-oncall README states that there are no slash commands in Slack. You ask @Claude in the channel in plain language, and the matching skill runs. Saying "@Claude where are we?" in a live incident channel runs `incident-sitrep`, which posts a short status update. Saying "@Claude set up oncall" in a team's public monitoring channel runs `oncall-init`, the setup skill. Once an incident is mitigated, "@Claude write the postmortem" in the incident channel runs `incident-postmortem`.